An open-source maintainer pushes small improvements to his Claude Code plugin several times a week and keeps forgetting to bump a number by hand. He wonders whether he has to.

Claude Code offers two versioning approaches, and he should choose one before the first release. In the first, he sets `version` in `plugin.json` and increments it on every release. In the second, he leaves `version` out, and Claude Code identifies the plugin by its commit SHA instead. That second option is for a git-hosted marketplace, the JSON catalog that lists his plugin kept in a git repository.

Frequent pushes make the commit SHA approach a good match for him. One consequence: `claude plugin validate --strict` fails on a missing `version`, so he should run validation without `--strict` once he omits the field.